**Questions and Answers on Ramp Data and Its Vendor Tools**

*What is Ramp Data?*
It is a plugin in the Claude marketplace for searching and analyzing Ramp spend across 50,000+ businesses. The listing page carries an "Add to Claude" link.

*How does a Claude user reach the data?*
Access runs through the Ramp Data MCP, the integration that makes Ramp Data available to Claude users as a set of tools.

*Where does the data come from?*
The listing describes its origin as "billions of dollars in real corporate spend across 50,000+ businesses."

*Which part deals with vendors?*
Ramp Rate does. It is the part of Ramp Data that covers vendor adoption, pricing, and switching trends. The other named part, the AI Index, addresses how businesses are spending on AI.

*Which tools are named for work on particular vendors?*
Three Ramp Rate tools fit that description:

- `ramp_rate_resolve_vendor`
- `ramp_rate_get_vendor_profile`
- `ramp_rate_compare_vendors`

Going by their names, they concern resolving a vendor, getting a vendor profile, and comparing vendors. The first two use the singular `vendor`, and the comparison tool uses the plural `vendors`.

*Who uses Ramp Data, and who cites it?*
By the listing's account, it is used by founders, procurement leads, researchers, investors, and policy analysts. The same listing says that leading publications cite it, and it names NYT, WSJ, and Bloomberg as examples.